Agents on a self-hosted Claude Managed Agents server name a model by one ID, and a model gateway may expect a different ID for it. With `inference.provider: gateway`, you must supply a map from every ID that agents can name to the gateway's ID, with all values quoted. The map is file only: it goes in `compose.config.yaml` on Docker Compose, or in the Helm chart's `server.config` value on Kubernetes, and no environment variable sets it. Its key is `inference.gateway.model_map`.